**Q: Once I've answered its questions, does the `/legal-response` skill in Anthropic's legal plugin just send the reply?**

It does not. Step 5, "Generate Response," tells Claude to populate the template with the gathered details and then present the draft to you for review before sending. The step also sets what the draft should be like:

- Its tone is professional, clear and not overly legalistic for business audiences.
- It includes all required legal elements for the response type.
- It references specific dates, deadlines and obligations.
- It gives the recipient clear next steps.
- It carries appropriate disclaimers or caveats.

The skill, part of the Legal Productivity Plugin, also says it does not provide legal advice and that qualified legal professionals should review responses before they are sent, especially regulated communications.